A DevOps engineer has ten minutes before a meeting and wants one thing: a sample configuration file written by Anthropic's own people. Knowing the layout of the GitHub repository anthropics/claude-code-playground takes her straight to it.

The `claude-code/` directory has five subdirectories:

- `hooks/`: hook examples, one folder per hook
- `claude-md/`: real `CLAUDE.md` files with commentary
- `settings/`: `settings.json` examples
- `workflows/`: end-to-end personal setups, one folder per person or workflow
- `mods/`: plugins that change what Claude Code does or draw their own UI

Her sample is in `claude-code/settings/`. Skills sit elsewhere: the top-level `skills/` directory, outside `claude-code/`, holds reusable skills that are not in the official marketplace. The Anthropic DevRel team maintains the repository and provides its entries as-is.